Which matters more for a self-hosted Claude Managed Agents deployment: a quick first tool call, or no sandbox for sessions that never need one? For the quick call, keep the default, under which a worker can start the sandbox at session creation. To save sandboxes, hold the start until the first tool call that requires one. These choices are `immediate` and `tool_call`, the values of `scheduler.sandbox_claim` (`CMA_SCHEDULER__SANDBOX_CLAIM`).